**I'm an admin. My understanding is that Claude Data gets switched on by default but that I can override it. Have I got that right?**

Yes, though the timing differed by plan. Anthropic's general availability announcement for Claude Data (formerly Claude Dashboards) said it was on by default on Team plans. For Enterprise plans, the announcement said it was set to turn on by default on November 20. Admins can change that setting at any time, and the control is in Organization settings > Artifacts.